A user types a question about termination clauses into a tool that holds many contracts. Beforehand, the developer had Claude write a concise summary of each contract in the corpus. Now Claude looks at those summaries and ranks every one by its relevance to the question. This pattern of summarizing each document and then ranking the summaries against the query is called summary indexed documents, and it is an advanced form of retrieval-augmented generation (RAG).